**Existing block parsing still finds its fields**

Code that already reads a tool's name and arguments from Claude API responses finds them in the usual places when the request comes from a script. Programmatic tool calling (tool version `code_execution_20260120` or later) lets Claude's code call your tools, and the resulting block still carries `"type": "tool_use"` with values such as `"id": "toolu_def456"`, `"name": "query_database"` and `"input": {"sql": "<sql>"}`. Those four fields do not reveal the origin. To learn that code execution issued the call, read `caller`.